**Q: I thought Claude Code reviews were just for pull requests. Can it check work that isn't committed or applied yet?**

Yes, review can happen earlier than a pull request. For local edits that you haven't committed, send this prompt from the Claude Code prompt library:

```
review my uncommitted changes and flag anything that looks risky before I commit
```

Infrastructure changes can be reviewed before you apply them too. Paste your Terraform plan output into the prompt first, then send:

```
here is my Terraform plan output. what is this going to do, and is anything here going to cause problems?
```

That second prompt asks Claude Code two things about the pasted plan: what it will do, and whether anything in it will cause problems.